Claude may need to reach something outside the conversation: a proprietary tool or data source, a development environment (local files, IDEs, version control), a business tool (a CRM system or project management platform), or external data held in Google Drive, Slack, GitHub or a database. For all four kinds of need, the building block that Anthropic recommends in its guide "Skills explained" is MCP, the Model Context Protocol, an open standard that links AI assistants to external systems.